The `StringEquals` entry in the KMS key policy for customer-managed encryption keys (CMEK) on Claude Platform on AWS decides which workspaces may encrypt and decrypt with the key. The sample policy includes it, and you list each permitted workspace's compartment ID in place of the placeholder:

```json
"StringEquals": {
  "kms:EncryptionContext:anthropic:compartment_uuid": ["<COMPARTMENT_UUID>"]
}
```

Deleting the entry opens the key to every workspace in the AWS account. In that case the `ArnLike` entry on `aws:SourceArn` stays.